A regional newspaper's engineering manager wants one upgrade calendar. Headline suggestions run on Claude Sonnet 5, comment triage runs on Claude Haiku 5.5, and long investigative summaries run on Claude Opus 5.6. She assumes that the older Sonnet is tracked somewhere apart from the current lineup, and she is about to ask three developers to hunt for dates.

No hunt is needed. The Claude Platform "Model deprecations" page (https://platform.claude.com/docs/en/about-claude/model-deprecations) covers every Claude model, giving lifecycle status and retirement commitments. A legacy model such as Claude Sonnet 5 can be looked up there next to the others, so she can fill in the whole calendar from one address.

Her Claude Sonnet 5 row reads Active (legacy), with retirement not sooner than June 30, 2027. That date is the earliest the model can be retired, and Claude Sonnet 5.6 is the suggested migration target.